An idle timer that restarts only on visible words can expire while Claude is still thinking, even though the Claude API stream is open and delivering events. There are two remedies, for clients and proxies alike. Make every received event restart the timer, or raise the timeout. The first remedy works because the API keeps sending events with no text during thinking, such as `thinking_delta` events whose `thinking` string is empty.